A run of the MCP Inspector CLI that exits `1` with the code `events_unsupported` sent no events request at all. Two situations cause it for `events/list` and `events/poll`: the server does not advertise event support, or the CLI connected with a legacy protocol. Adding `--protocol-era modern` to the command, or `protocolEra: "modern"` to the server's catalog entry, addresses the second case. The requirement comes from the MCP Events extension, `io.modelcontextprotocol/events`, which is defined only for protocol version 2026-07-28 and later.

```bash
mcp-inspector --cli https://example.com/mcp --protocol-era modern \
  --method events/poll --event-name deploy.completed
```